**Q: Our setup is an on-prem Kubernetes cluster, GitHub Actions pipelines and some services behind Okta and SPIRE. Which of them are stuck with static Claude API keys?**

None of them. Workload Identity Federation exchanges a signed JWT from an identity provider for a short-lived Anthropic access token, and it covers all four:

- **Self-managed or on-premise Kubernetes:** projected service-account tokens.
- **GitHub Actions CI workflows:** the Actions OIDC token.
- **Okta service applications:** the client-credentials flow.
- **SPIFFE workloads:** JWT-SVIDs (SPIFFE identity tokens in JWT form) from SPIRE, Idira Secure Workload Access or another conformant issuer.

In the Claude Console's **Connect workload** wizard, GitHub Actions and Kubernetes have their own tiles. For Okta or SPIFFE, select **Custom OIDC**.